Getting back to the plan tab in VS Code, and commenting on a plan during the time it awaits approval, is done through the plan title. Claude Code 2.1.336 gave the title this role in the VS Code extension's new look. The comments are tied to a condition: the plan has to be waiting for approval.